A penetration tester running an automated patching setup notices that some generated fixes are good and others are bad, and he spends hours sorting them by hand. Anthropic's guide "Using LLMs to secure source code" (May 27, 2026), about securing code with Claude Opus, reports that one pentester had this same problem. That tester's generated patches stayed inconsistent until the harness, the program that runs and instructs the model, told the model to validate each patch by re-running the proof of concept against the patched code. A proof of concept (PoC) is a reproducible demonstration that triggers the vulnerability. Re-running it gave the model feedback to iterate against. According to the guide, patch quality jumped in that tester's case, and the change saved time on human review.